"prompt is too long" is the message of the 400 `invalid_request_error` that signals context window overflow by the input itself. The Claude API returns it when the input alone already exceeds the model's context window, and it does so on every model. This differs from the case where the input fits but input tokens plus `max_tokens` exceed the window: Claude 4.5 models and newer accept such a request, and earlier models return a validation error by default.